**Append-only requests on the Claude API**

Append-only is the request style that keeps thinking blocks, which hold Claude's reasoning, valid on models with preserved thinking such as Claude Sonnet 5.5. It comes down to three habits. First, each assistant turn goes back to the API exactly as it arrived, and that includes thinking blocks with empty text. Second, `system` and `tools` are built a single time per conversation, and that copy is what every request sends. Third, any update becomes a new message at the end of the conversation, and later requests leave it there.